Two developers at the same organization can be metered differently for Claude Code if they signed in by different methods, since metering follows whichever method each person authenticated with. Someone on the Claude Console or a cloud provider generates per-token charges billed to the organization. The access route (Claude for Teams or Enterprise plan, Claude Console, or cloud provider) is what decides which cost controls the organization has.